**The longer sign-in for Claude Desktop SSH sessions**

The longer sign-in is a Claude Code login on an SSH session's remote machine that lasts up to 30 days. Only some plans and organizations get it. Where it applies, it arrives the next time you sign in to Claude Desktop with an SSH connection saved. Desktop gives no indication of whether you have it. The duration matters because a task left running on the remote machine waits or stops when its sign-in expires.